Short on disk space, a data engineer named Alberto drafted a script to delete everything in `~/.claude/` that he didn't recognize. He already knew about the well-described application data, such as transcripts, plans and prompt history, but several other entries were a mystery.

Depending on which features you use, Claude Code stores additional files in `~/.claude/` beyond that listed application data. Among these extras, caches and lock files are safe to delete. The following state files should be kept, so Alberto's script needs to exclude them:

* `.credentials.json`: his login credentials
* `agent-memory/`: subagent memory
* `jobs/` and `daemon/`: background session state

For routine space savings he can also lower the `cleanupPeriodDays` setting, which controls how long Claude Code keeps session data such as transcripts. The default is 30 days and the minimum is 1.